# Design note: keeping our CLAUDE.md small

**Background.** CLAUDE.md is the Markdown file through which a project gives context to Claude Code. Whether a Claude Code session is frustrating or productive often depends on context, so the file deserves deliberate design. This note records four decisions for our repository.

**Decision 1: observe before writing.** We follow the recommendation in Claude Academy's Claude Code 101 course and begin the project without a CLAUDE.md. The places where we constantly have to course-correct Claude Code tell us what the file must contain. This keeps it compact and limited to necessary information.

**Decision 2: begin with three topics.** The first version covers our stack, our preferences and our commands. We build on it as we go.

**Decision 3: reference the documentation we already have.** Claude Code lets a CLAUDE.md point to project documentation with the @ symbol and a file path. For our README we add:

```markdown
## README.md

Please read if you need more info: @README.md
```

**Decision 4: keep personal preferences out of the shared file.** Claude Code has a hierarchy of memory files that depends on who each file is for. The project-level CLAUDE.md is shared with the team. The user-level CLAUDE.md is for one person: it lives in that user's configuration folder and applies across all of their projects. A preference that belongs to one developer goes into that developer's user-level file, and the project-level file holds what the team shares.